**What happens after three failed fix attempts**

Three is the number of failed fix attempts after which an architectural review is triggered in one debugging methodology for Claude Code. This threshold is a safeguard in the systematic debugging approach of the Superpowers plugin, as its Claude marketplace page describes it. The same approach also demands that the root cause be investigated before any fix is made.